**Why a ringtone is slightly larger after download**

A phone personalization app has Claude synthesize short WAV tones. To display sizes early, the developer reads the byte count from an `ls -l` that Claude ran, then finds every downloaded tone is a few kilobytes bigger.

The extra bytes are a C2PA Content Credential. On the Claude API, supported image, video and audio files produced by Claude's code execution tool carry this signed manifest in their metadata when fetched through the Files API. The manifest adds a few kilobytes, so both the size and the checksum of the download differ from those of the copy inside the container. The file's visible content stays unchanged.

Signing needs no change to requests or response handling. The usual Python SDK download is enough:

```python
file_metadata = client.files.retrieve_metadata(file_id)
file_content = client.files.download(file_id)
file_content.write_to_file(file_metadata.filename)
```

Sizes and hashes shown to users should be measured on the downloaded file.